**Q: Our company is on Claude Enterprise. Does every employee get Claude Code cloud sessions, the way Pro users do?**

Not automatically, because access on Enterprise depends on the seat type. Anthropic makes Claude Code cloud sessions available to Enterprise users who have premium seats or Chat + Claude Code seats. Outside Enterprise, cloud sessions are available on three plans: Pro, Max, and Team. Cloud sessions, formerly named Claude Code on the web, are Claude Code sessions that run on Anthropic-managed cloud infrastructure. To find out whether a particular colleague on Enterprise can use them, check whether that person holds a premium seat or a Chat + Claude Code seat.